**Does a tool confirmation start a new turn span?**

For Managed Agents with async tools, the answer depends on thread state. An idle thread that a `user.tool_confirmation` takes to `running` gets a new turn span, regardless of other calls still waiting on the application. A thread already `running` gets none, and both the tool use and its confirmation may fall inside a single turn span. Don't look for a span for the agent's tool-calling script; the Claude API emits none. Tool spans attach to the OpenTelemetry span of the turn they run in, `anthropic.session.turn`.